**Side by side: attended and unattended latency experiments**

When `/claude-api latency-optimize` (part of the claude-api skill) has been asked to try changes in a Claude API project, where those changes land depends on whether the user is around.

| | User present | User away |
|---|---|---|
| Place of work | The working tree | A copy of the project in a temporary directory the session can already write to |
| Application files | Edited, uncommitted | Left as they were |
| Form of each change | Applied one at a time, or each as its own patch | Returned as a patch file |
| Timing code | — | Included among the patch files |
| Branches | Switched only after asking | No new branch for the experiments |

Several practices are common to both columns.

An edit is only a proposal until it has been measured, and nothing is committed without asking. Keeping changes separate means that a developer who likes the second of three edits can revert the first and third without disturbing it.

A setting that exists only to be measured stays in a test runner or behind a flag. If two values of a limit are being timed, for example, the runner or the flag selects between them.

The measurement follows one pattern wherever it is taken. The current setup and the change are timed in the same run, on the same tasks, from the same client. An unattended result from 3 a.m. cannot be set against a number recorded the previous afternoon, because traffic load and time of day shift latency; the baseline has to be timed at 3 a.m. beside it. A difference too small to separate from the noise is reported as "can't tell".